**Handling the `transcript_read_server_busy` error code**

The error code `transcript_read_server_busy` identifies a retryable 429 from the Claude Enterprise Compliance API. It appears in `error.details.error_code` and can occur when `GET /v1/compliance/apps/sessions/local/{session_id}/messages` reads a very large local session (one run on a user's machine). The organization has not exceeded a rate limit. Read the `retry-after` header, pause for that many seconds, and repeat the identical request, keeping the `page` value if there was one. The endpoint's 400 for a page too large to read is the opposite case and should not be retried.